A sales rep at a logistics software firm gets an email from someone she has never heard of and wants to know whether he is worth a call. She does not know if he is in her company's system at all.

The contact-research skill handles this question. It belongs to the partner-built Common Room plugin in Anthropic's knowledge-work-plugins GitHub repository, which connects Claude to Common Room's MCP server. The skill researches one specific person using Common Room data, and it covers people who are not yet in the user's workspace. It triggers on requests such as "who is [name]", "look up [email]", "research [contact]", "is [name] a warm lead" and "what does [email] do", or on any contact-level question. She could type "look up" followed by his address, or ask whether he is a warm lead.